A product manager's team has an AI in Slack that speaks only when someone calls it by name. He is debating whether to let it join in unprompted.

The fintech startup Kikoff tried both with Claude Tag, the product that adds @Claude to Slack channels. According to Anthropic's "The Claude Tag guide for startups" (November 13, 2026), Kikoff started with Claude contributing to the conversation only when mentioned, and its biggest wins came once the team let Claude jump in on its own.

The guide's example is a broken sign-up. Claude traced the failure to a backend change, sized the impact and named the team that owned the fix. It also opened a draft PR (pull request) so that the app would fail softly in the meantime. The product manager can follow the same order: mentions first, then unprompted participation.